The grace period for Sealed Safety Data in Enterprise Frontier Safeguards (in beta) lasts up to 24 hours. It applies when Anthropic can't write Sealed Safety Data, meaning encrypted prompts, responses, and model reasoning, to your customer-owned bucket. Requests to the workspace keep working during the grace period, and Anthropic might refuse them after it ends. The same limit holds for Amazon S3 buckets and Google Cloud Storage buckets.